Internal-organization use of Enterprise Frontier Safeguards (EFS), meaning EFS for a company's own team's work, bypasses the Verification Portal on Claude Platform on AWS and Claude Models on Google Cloud (Anthropic managed). On those platforms an admin uses the portal to accept the terms for offering EFS to customers. For the internal case, the company contacts its Anthropic account team in place of the portal.